The incident mode of the `/brief` skill, part of Anthropic's legal plugin for in-house legal teams, includes an instruction about external help. Claude is told to "Recommend outside counsel engagement if the matter is significant". The recommendation depends on that condition, so it is not a fixed element of every incident brief and applies only to significant matters.